Claude Ship usage is billed on tokens, so Anthropic notes that turning it on can add to an organization's costs. Four things determine the amount: the number and size of pull requests covered, the review level, how often reviews run, and how much work PR Steward, the agent that fixes pull requests, does. Admins can set spend limits for Code Review and PR Steward. Running the `/ship` command counts as regular Claude Code usage.